# Anatomy of a Vue 3 Video Component in the Zoom Plugin

The Zoom plugin is a partner-built Claude plugin in the GitHub repository anthropics/knowledge-work-plugins, under `partner-built/zoom-plugin`. Its Video SDK web guide, Framework Integrations, points Vue 3 and Nuxt 3 developers to the official quickstart zoom/videosdk-vue-nuxt-quickstart (branch `main`) and shows a Composition API component, `components/VideoSession.vue`.

**Inputs and state.** The component is written in `<script setup lang="ts">`. It receives the session topic, the signature and the user's name as props, and it keeps five values in `ref()`s: the client, the stream, a joined flag, the video container element and the participants.

```typescript
import { ref, onMounted, onUnmounted } from 'vue';
import ZoomVideo, { VideoClient, Stream, VideoQuality } from '@zoom/videosdk';

const props = defineProps<{
  topic: string;
  signature: string;
  userName: string;
}>();

const client = ref<typeof VideoClient | null>(null);
const stream = ref<typeof Stream | null>(null);
const isJoined = ref(false);
const videoContainer = ref<HTMLDivElement | null>(null);
const participants = ref<any[]>([]);
```

**Lifecycle.** Vue's `onMounted` hook is where the client comes into being. It calls `ZoomVideo.createClient()`, awaits `zmClient.init('en-US', 'Global', { patchJsMedia: true })`, stores the client and attaches event listeners. The matching `onUnmounted` hook awaits `client.value.leave()` and then calls `ZoomVideo.destroyClient()`.

**The roster.** Three of the listeners, for `user-added`, `user-removed` and `user-updated`, share one callback that reloads the list.

```typescript
const updateParticipants = () => {
  if (client.value) {
    participants.value = client.value.getAllUser();
  }
};
```

The template loops over `participants` with `userId` as the key. Each row prints the person's `displayName` and reads `bVideoOn` to show either Video On or Video Off.